# How an environment-variable secret reaches a service in Claude Managed Agents

Many command-line tools and SDKs look for their key in an environment variable. Claude Managed Agents serves these clients through vaults, which store credentials that Anthropic manages for the developer. Vault credentials fall into two categories. MCP credentials (`mcp_oauth` and `static_bearer`) authenticate MCP servers. The other category, `environment_variable`, is the subject here.

An `environment_variable` credential is identified by its `secret_name`, which is the name of the variable. Inside the sandbox, where the agent's code runs, that variable holds only an opaque placeholder. The real value is swapped in at egress, the point at which a request leaves the sandbox. Two limits apply to the swap. It happens only for requests to the credential's allowed hosts, and it covers only headers and body. A placeholder in the URL path is never replaced, so path-secret endpoints such as Slack incoming-webhook URLs cannot be vaulted.

The mechanism suits CLIs, SDKs and direct `curl` calls from the `bash` tool, provided that the client sends the secret verbatim in the request. Self-hosted sandboxes do not support this credential type yet. There, a custom tool is the alternative: the application that already holds the credential executes the allowed call and returns a `user.custom_tool_result` event.

The API does not reveal the value either. `secret_value` is write-only, as are `token`, `access_token`, `refresh_token` and `client_secret`. One exposure remains: responses reach the sandbox unredacted, so a service that echoes request headers can send the secret back. Allow only hosts you trust.